**When the first draft sounds like anyone could have written it**

Tom sells refurbished bicycles and asked Claude for a product description. The result was bland and far more formal than the way he talks to customers. He is ready to close the window and write it himself.

With Claude, Anthropic's AI assistant, iteration is key. The first response is a starting point, and it gets refined through conversation. Generic responses and the wrong tone are common challenges, and both can be fixed with more specific context. Tom can reply in the same conversation: his buyers are students on a budget, this bike is a steel commuter with new tires, and his shop's voice is relaxed and a little jokey. If the next draft still misses, he says which part is off, adds the missing detail and keeps refining.